Late in a literature review, a research assistant is having Claude look up one reference after another from a long bibliography. Partway through, a message appears saying that a limit has been reached, and she fears that she has to set everything up again or has lost access.

She has run into the rate limits on the server behind Claude's PubMed connector, the integration that links Claude to the PubMed database of biomedical literature. A rate limit caps how quickly requests can be made. The PubMed server has these limits in order to comply with NCBI guidelines, and the connector's data all comes from official NCBI sources.

The remedy for a rate limit message is to wait briefly and try again. After a short pause, she can ask Claude to pick up with the reference where it stopped.